The Zoom plugin's general skill runbook, in Anthropic's knowledge-work-plugins repository, offers two event models for a Zoom integration, `webhooks` and `websockets`, and its decision tree picks between them by latency. An integration that needs the lowest-latency events should use websockets. In all other cases the runbook treats webhooks as acceptable.